MCP tunnels access follows a different route in each product. On Claude Platform, which serves apps and agents built with the Messages API or Claude Managed Agents, you request access to the research preview. For Claude Enterprise, which serves organization members in claude.ai, you ask your Anthropic account team. Either route leads to the same kind of feature: a path from Claude to a Model Context Protocol (MCP) server inside your private network.